A validation error after returning a large screen capture to Claude can mean that the picture exceeded the model's image size limits. Oversized images in a `tool_result` (the block that answers a tool call) are refused by the Claude API, not shrunk. Declaring a width and height is no remedy, because there is no display dimension setting to fill in. Resizing before the image is sent is the application's job, for zoom images as well as screenshots, whenever it uses the computer use toolset, `computer_toolset_20260801`.